To run a latest-generation Voyage AI text embedding model on your own, use the open-weight one published on Hugging Face with an Apache 2.0 license: `voyage-4-nano`. Running it yourself is necessary because it is unavailable through the Atlas Embedding and Reranking API. Expect 2048-dimension vectors by default, in contrast to the 1024 default of a model like `voyage-4`, with 1024, 512, and 256 as alternatives. The context holds 32,000 tokens.